A portfolio analyst at a small biotech reads a forecast of a trial's chances and notices that one input could be understood in two ways. She wants to know which reading the simulation used and who picked it. The Clinical Trial Forecast skill in the anthropics/life-sciences repository addresses this in its simulation brief, the prompt for the agent that builds the simulation. The brief calls the parameter sheet, `params.json`, authoritative and tells the agent to "Implement it literally". Where the sheet is ambiguous, the agent is to choose the simplest faithful interpretation. It must then record that choice in two places: in `run_log.txt` and in the report's "Implementation choices" table. The analyst can therefore look for her input in that table, or in the log, to see which interpretation was taken.